Clearing what Claude Code has stored about one project means touching several places. The project's entry in `~/.claude.json` holds trust, history, and MCP servers. The prompts typed in that project are lines in `history.jsonl`. Each session has entries under `tasks/`, `debug/`, and `file-history/`, while transcripts and auto memory sit under `~/.claude/projects/`. One command deletes all of these for the project whose path you pass, and that command is `claude purge`:

```bash
claude purge ~/work/my-repo
```